**Q: I've run projects for years and seen plenty of warning metrics that nobody acts on. Does the What If the Lookout Built This review just name a metric to watch?**

It goes further than naming one. According to its Claude marketplace listing, the review from What If the Lookout Built This, a plugin by Lex from SigmaStudioz, identifies "the leading indicator with its lead time and a trigger that reaches a named person." A leading indicator is a signal that moves before the damage arrives, and its lead time is how far in advance it gives warning. The trigger is the part that addresses your concern: the listing specifies that it reaches a named person, so the warning has a specific recipient.